**Q: How does skill-creator open the results page for review, and does the command change on later rounds?**

The skill-creator skill in Anthropic's claude-plugins-official repository starts its viewer script in the background and stores the process ID:

```bash
nohup python <skill-creator-path>/eval-viewer/generate_review.py \
  <workspace>/iteration-N \
  --skill-name "my-skill" \
  --benchmark <workspace>/iteration-N/benchmark.json \
  > /dev/null 2>&1 &
VIEWER_PID=$!
```

The viewer presents both the qualitative outputs of the test runs and the quantitative data in `benchmark.json`. The command gains one argument from iteration 2 on: Claude also passes `--previous-workspace <workspace>/iteration-<N-1>`, which points at the prior iteration's directory. The skill asks Claude to create the viewer with `generate_review.py` and says that there is no need to write custom HTML.